**What do I put in `server.json` for a Docker image? I assumed `"registryType": "docker"`.**

The value is `"oci"`. `server.json` is the file that describes your server to the MCP Registry (currently in preview), and a Docker/OCI image goes in its `packages` array:

```json
"packages": [
  {
    "registryType": "oci",
    "identifier": "docker.io/yourusername/kubernetes-manager-mcp:1.0.0",
    "transport": {
      "type": "stdio"
    }
  }
]
```

Here `identifier` is the full image reference, including registry host and tag, and this example uses the `stdio` transport. The image also needs an `io.modelcontextprotocol.server.name` annotation matching the server name, which the Registry checks to verify ownership.